**Avoiding sandbox timeouts during long Claude searches**

One big loop that runs many searches in a single code cell can exceed the sandbox's per-cell wall-clock limit and time out. When the tool prompt tells Claude what that limit is, Claude divides the work across shorter cells. The Claude Cookbook's agentic search harness of June 25, 2026, run on `claude-sonnet-5-5` through the Messages API, relies on this. The code execution tool version whose prompt includes the disclosure is selected with `"type": "code_execution_20260521"`.